After upgrading his runners, Idris sees variables named `GIT_CONFIG_KEY_0` and `GIT_CONFIG_VALUE_0` in his custom clone script, though he never set them. He worries that developers' own git commands changed too.

The Claude Code self-hosted runner (public beta on Team and Enterprise plans) adds them on v2.1.280 or later. Before the `checkout` or `post-session` lifecycle hook runs, the runner sets git settings in the hook's environment as `GIT_CONFIG_COUNT`/`GIT_CONFIG_KEY_n`/`GIT_CONFIG_VALUE_n` pairs and as git environment variables.

The reason is that these hooks hold the session's access token, while the git they run reads files that sessions can write, such as `~/.gitconfig` and a checkout's `.git/config`. Git ranks the runner's settings above every configuration file. They apply only to the git that the hooks run, so the session's own git isn't affected by them.